`daily-briefing` is a skill in the Omnicasa plugin for Claude that produces an Omnicasa daily briefing for a real estate agent. The briefing shows the agenda grouped by property visit, along with tasks that are due and tasks that are overdue. Its description says to use it when the user asks what's on today or tomorrow or wants a morning overview.